**We set `DISABLE_AUTOUPDATER`, so marketplaces with "Sync automatically" in Claude Desktop 3P are frozen too, right?**

No. `DISABLE_AUTOUPDATER` has no effect on those updates. The **Sync automatically** switch exists in Claude Desktop 20.12914.0 or later on third-party (3P), on marketplaces that a user adds outside **Code**, and Claude Desktop performs those updates itself.

To stop them, use one of the Claude Desktop keys: `disableAutoUpdates` set to `true`, `disableNonessentialTelemetry` set to `true`, or `userPluginMarketplacesEnabled` set to `false`. These respectively also stop the app's own updates, stop product analytics and Claude Code's other nonessential requests to Anthropic, and hide marketplaces that you didn't provision. Once a key blocks the sync, a user can't restore it with `FORCE_AUTOUPDATE_PLUGINS`.